The Meeting SDK Unreal 5-Minute Preflight Runbook, in the Zoom plugin of Anthropic's knowledge-work-plugins repository, has a fast decision tree with an entry for a UI that loads but cannot join the meeting. The runbook traces this symptom to a wrong role, a wrong ZAK (the credential used for host start flows), a wrong password field, or invalid meeting data.